**Beginner here! My tutoring chatbot on Claude Sonnet 5 gives correct answers but feels a bit brisk. What would I even write to soften it?**

Two sentences are a good start. For a product whose voice is warmer or more conversational, add this to your prompt for Claude Sonnet 5:

```text
Use a warm, collaborative tone. Acknowledge the user's framing before answering.
```

The first sentence sets the overall register. The second asks the model to recognize how the student put the question before it gives the answer.

Don't reach for sampling settings to change the feel. On Claude Sonnet 5, setting `temperature`, `top_p`, or `top_k` returns a 400 error, so tone is guided through system-prompt instructions.